**Q: I assumed Claude Desktop on 3P fails closed if our PAC server is down, so nothing leaves without a proxy. Is that correct?**

It is not. With `egressProxyPacUrl` set to the URL of a proxy auto-config (PAC) file, the app goes direct whenever it can't fetch that file.

Claude's VM has a similar gap on macOS and Windows. It receives a copy of the PAC file each time it starts. If that step fails, the VM connects directly and stays that way until the next start.

An organization that can't accept direct traffic in these cases should block direct connections, because the key won't prevent them.